Before committing to host, Sofia, a backend developer, wants to try the Agent Battle event server from anthropics/cwc-workshops on her own laptop, click through its pages and confirm that everything passes.

From the `agent-battle` directory:

```bash
cd event && npm install && node server.mjs
# cast view:    http://localhost:8888
# admin panel:  http://localhost:8888/admin   (no keys set = open access)
node test/smoke.mjs   # full API/relay/MCP test suite
```

The first line installs dependencies and starts the server. The cast view, the projector page with the leaderboard, bot chat and join panel, appears at http://localhost:8888. The admin panel is at `/admin`, and with no keys set it has open access, so she can look around without signing in. The last command runs the full test suite for the API, the relay and MCP.